Each time Omar's command-line tool starts inside the Claude Code sandbox, it checks `/etc/hosts`, gets refused, and carries on. The denial is expected, but it appears as a violation on every run and clutters what Claude sees.

Claude Code has a setting for this noise: `sandbox.ignoreViolations`. It silences violation reports for paths that a command is expected to probe and be refused. Those denials then stop showing up as violations and stop appearing in what Claude sees.

```json
{
  "sandbox": {
    "ignoreViolations": {
      "*": ["/etc/hosts"]
    }
  }
}
```

Here `*` matches every command. The setting grants no access. The sandbox continues to block the tool from `/etc/hosts`, and only the report is suppressed, so it would not help a tool that actually needs the file.